`diff` is a built-in Claude Code mod, that is, a plugin whose behaviour lives in a hooks module and which ships inside Claude Code. It provides the `/diff` command. That command shows the session's uncommitted changes in a pane beside the transcript, listed file by file with their hunks. The pane is refreshed as Claude edits files and runs commands.